**Part of our traffic is moving to Microsoft Foundry and part to Google Cloud. Does the IP list we built in the Claude Console follow it there?**

It doesn't. The Claude Platform IP allowlist, a beta feature that limits covered requests to IP ranges you trust, does not apply to these four offerings:

- Claude in Amazon Bedrock
- Claude Platform on AWS
- Claude Models on Google Cloud
- Claude in Microsoft Foundry

Claude Platform on AWS is easy to overlook because its name includes "Claude Platform", but it is excluded along with the other three. Requests that you move to any of these offerings aren't compared with your organization's list of allowed ranges.